A new user of the Windsor.ai for Social Ads plugin for Claude has a skill for signing in to the Windsor.ai social ads MCP (Model Context Protocol) server, linking ad accounts and reaching a first answer. It also handles reconnecting a Meta Ads, TikTok Ads, LinkedIn Ads, Pinterest Ads or Snapchat Ads account. The skill is named social-ads-get-started.